The Claude apps gateway ties the joining and leaving of Claude Code developers to the organization's Identity Provider (IdP), the system that the gateway authenticates developers against. Onboarding a developer means adding that person to the IdP. Offboarding means removing the person from it. The gateway is Anthropic's self-hosted control plane for Claude Code on Amazon Bedrock and Google Cloud.